**Prompt scoring across versions**

Prompt scoring in a prompt evaluation (eval) workflow gives each version of a Claude prompt an objective measurement, the average of the grader's scores for its responses. Comparing these scores between versions determines which one performs better. After the comparison, the developer has two options: use the better-performing version, or continue iterating on the prompt to reach even higher scores.